"17 failures" is all that the log says after a test run of a Claude-powered veterinary appointment scheduler. The developer can't tell hangs from grader bugs, or whether any of those calls were billed.

The `errors.jsonl` sidecar in the `/claude-api build-eval` layout answers these questions. It holds one line per attempt that failed before yielding a scorable output. Every line carries the failure class, such as a timeout or a harness-or-serving error, and the retry count. When the API call did complete, as it has when the grader crashes afterwards, the line also stores the attempt's `model` and `usage`. That usage counts toward spend, since the call was billed.

The file is append-only across resumes, and a later success in `results.jsonl` supersedes a case's error rows. The eval report prints each variant's error count next to its case count.